The instructions for an agent at a genealogy website open with "install whatever you need first." On the team's Kubernetes cluster, that step never succeeds, and the agent cannot run the family-tree scripts.

No rewording will help. Anthropic's `cma-sandboxes` Helm chart, which gives each Claude Managed Agents (beta) session its own pod, runs the sandbox image as a non-root user with a read-only root filesystem. An agent therefore cannot add packages while a session is underway. It has what the published image contains: Alpine Linux with `bash`, `curl`, `jq`, and the `ant` CLI.

Additional tools, Python or Git for instance, have to be built in ahead of time. That means building both of the chart's images from the repository at the release's tag, pushing them to the team's registry as `cma-dispatcher` and `cma-sandbox`, and setting `image.registry` to it.